Back in January, a market researcher named Aiko opened a Claude conversation about survey wording, and she has added to it every week or two since. Her company has announced a 30-day limit on chats, and she fears the thread is already too old.

The age of the thread does not decide it. Her company uses custom data retention controls on a Claude Enterprise plan, and these count from the last observed activity. For a chat, the retention period begins at the time of the last message in the conversation. Aiko's 30 days run from her most recent exchange, not from January. One exception matters: a retention period set for projects supersedes the period set for chats. If the thread does sit idle past its period, it is permanently deleted along with its artifacts.